**How `claude mcp get` and `/mcp` display a provided server in Claude Code**

`claude mcp get` and `/mcp` shorten what they show for an MCP server that an administrator provides through the `managedMcpServers` managed setting (Claude Code v2.1.259 or later). Both display the URL as its host only, for example `https://mcp.example.com/…`. `claude mcp get` also lists header names without their values. The values are not secret as a result: anyone who can read the managed settings on the machine can still read them.